A restaurant supply wholesaler has a Python function that returns product and supplier details by ID. The developer has been asking Claude to write "LOOKUP: id" in its replies and catching that line with a regular expression.

The Claude Messages API has a structured replacement: a tool definition. It has three fields, a `name`, a `description` of what the tool does, and an `input_schema` in JSON Schema that describes the arguments. The Python SDK types it as `ToolParam`:

```python
get_record: ToolParam = {
    "name": "get_record",
    "description": "Get a product or supplier record by ID.",
    "input_schema": {
        "type": "object",
        "properties": {"id": {"type": "string"}},
        "required": ["id"],
    },
}
```

The developer passes it as `tools=[get_record]` in `client.messages.create`. A call then arrives as a `"tool_use"` content block, and the requested ID is read from `block.input["id"]`.